**In the Zoom plugin's industrial collaboration scenario for Unreal, engineers join the call from the simulation app itself, correct?**

Correct. The Unreal Meeting SDK skill of the partner-built Zoom plugin for Claude, in Anthropic's knowledge-work-plugins repository, describes industrial remote collaboration as engineers joining a Zoom meeting from an Unreal simulation app. Two more elements complete the scenario. Shared scene context accompanies the live meeting discussion, so the conversation happens alongside a common reference to the scene. On the interface side, Unreal's Blueprint layer drives the UI interactions, which the skill characterizes as low-code.